One rule governs the deployment script at a community college's registrar office: if the check on the transcript-formatting plugin errors out, submit again. It cleared an error in spring. This time the error refuses to move.

Resubmitting suits only some errors from the content scan in Claude Platform's Plugins API, and the `reason` on an `errored` scan tells them apart. With `scan_did_not_finish`, the scan did not finish or its result is no longer available, and a new scan is the remedy. For an organization-owned plugin in a `manual` marketplace, uploading the same files as a new version gets one.

`scan_invalid_archive` is the opposite case. The scan refused or could not process the archive, so it never checked what the files say, and running it again does not help. The files must change: causes include very repetitive content and paths that differ only in letter case, such as `Read.md` and `read.md`.